System prompts are visible to more people than the ones who edit the configuration. Once the beta Anthropic Terraform provider manages a Managed Agents resource, the prompt is saved as plain text, and so are custom tool schemas, memory content, and the text of skill files supplied inline through `content`. The place where all of this is saved is Terraform state, so anyone able to open state can read it.